**`The database is on /mnt/*` in Claude Science under WSL**

`The database is on /mnt/*` means that Claude Science's data folder is on a Windows drive, which the app can't use under Windows Subsystem for Linux (WSL). If the folder has work you need, don't move it or remove the database, even if the message says to. If you also use Claude Science in Windows, quit it from its notification-area icon. Copy the whole folder somewhere safe before starting Claude Science again, and contact Claude support. The standalone app has closed: access ended December 16, 2026 (January 8, 2027 for Enterprise).